**Tool confirmation and define-outcome events in Go: keep the call, drop `type_`**

Building a user tool confirmation or a define-outcome event for Claude Managed Agents (beta) still goes through a constructor in Go SDK v2. What changed with API version `2026-10-21` is that a required type with a single value is a constant, so the caller no longer passes `type_`. Update your calls to these functions, whose names are unchanged:

* `BetaManagedAgentsDeploymentInitialEventParamsOfUserDefineOutcome`
* `BetaManagedAgentsEventParamsOfUserDefineOutcome`
* `BetaManagedAgentsEventParamsOfUserToolConfirmation`